# Worked example: reading the findings from Code Review for Claude Code

Priya's organization is on a Team plan and uses Code Review for Claude Code, which is also available on Enterprise plans but not with zero data retention enabled. Her repository uses the "After every push" trigger, which reviews every push to the pull request (PR) branch and is the option that runs the most reviews and costs the most.

She pushes a change to a pagination function and receives three inline comments, already deduplicated and ranked by severity:

- 🔴 **Normal:** her new loop skips the last page. Normal marks a bug that should be fixed before merging.
- 🟡 **Nit:** a small flaw in her new code. A Nit is minor and worth fixing, but not blocking.
- 🟣 **Pre-existing:** an older helper mishandles empty input. This marker means that the bug is in the codebase but her PR didn't introduce it.

Priya doubts the 🔴 finding, so she expands its collapsible extended reasoning section and reads why Claude flagged the loop and how it verified the problem. She fixes the bug and pushes. The push starts another review, which can catch issues that the new commit brought in, and Claude auto-resolves the thread for the loop she fixed.

Her PR has inconsistent indentation and no new tests, yet the review mentions neither. By default, Code Review concentrates on correctness, meaning bugs that would break production, and not on formatting preferences or missing test coverage. Her team can widen what gets checked by adding guidance files to the repository.

On her next PR the review finds no issues, and Claude posts a short confirmation comment.